**When a user doesn't want a provisioned skill**

A member of a Claude Team or Enterprise organization who has no use for a skill that was provisioned to them can toggle it off for themselves. Deleting it isn't possible for an individual user. If the skill should be taken away from the whole organization, or a new one added for everybody, that job falls to an owner, because adding and removing organization-wide skills is limited to owners.